**Q: Terms accepted. How do I tell whether EFS access went through?**

Open the Claude Console and select the organization that carries your customers' traffic. Then go to the Programs page at platform.claude.com/settings/programs and look at **Enterprise Frontier Safeguards**. A **Configure** button there means that the organization has access to Enterprise Frontier Safeguards (EFS). The button may not be visible right away, so if it's missing, wait a few minutes and reload the page. If it still doesn't appear after that, check whether your organization is one of the cases that need another step before you continue the setup.